A quality assurance lead learns that an AI research tool is about to expand from two teams to the whole R&D organization. He is told the rules can be written later.

Anthropic's Claude Science adoption roadmap says otherwise: "Governance should be settled before scale, not after." It lists four decisions to make:

1. Who owns each skill in the catalog, the shared collection of saved skills such as wrapped lab pipelines.
2. How a skill is QC'd (quality-checked) before it is shared beyond its author's group.
3. How provenance bundles, which are handed over so that an analysis can be re-run, are retained for analyses that feed regulatory or publication outputs.
4. How the network allowlist is reviewed when a group requests a new external database. Claude Science's network egress is deny-by-default.

He can use these four questions as his agenda before the next groups are onboarded.